**Reflection questions on multiplayer AI readiness**

The lesson reflection in the organizational checklist of Claude Academy's course "Building Effective Human-Agent Teams" suggests two questions. The first asks which of the five readiness questions the team would disagree about most; those five cover open information, written owners, tools, checks on an agent's work, and a written north star goal. The second asks what is private by habit on the team that could be open on purpose.